# Worked example: the request-body budget in srt-proxy

In srt-proxy, the standalone HTTP proxy of Anthropic's Sandbox Runtime, a separate process called the decider allows or denies each request. The decider can ask to see a request's body with `need_body`, giving a `max` size of at most 32 MiB. (The request head has its own limit of 2 MiB.) The proxy holds no more than 64 MiB of bodies for the decider at once, and it counts each body at its Content-Length or, failing that, at `max`.

Suppose three uploads arrive close together, the decider sends `need_body` with a `max` of 32 MiB for each, and it has not yet read any of the bodies.

| Request | Content-Length | Counted as | Total if held |
| --- | --- | --- | --- |
| A | 20 MiB | 20 MiB | 20 MiB |
| B | none | 32 MiB | 52 MiB |
| C | 16 MiB | 16 MiB | 68 MiB |

Requests A and B fit. Holding C would take the total past 64 MiB, so its `need_body` is refused with 503 and `decider_unavailable`. The proxy does not queue it.

The budget exists because of a known limitation: a `body` frame, the message that delivers a body to the decider, is not chunked. A single frame carries the entire body, and at the largest `max` of 32 MiB that comes to about 43 MiB as base64. srt-proxy holds both the body and its frame until the decider has read it.

A separate limit covers frames that the proxy has written and the decider has not yet read. Once they pass about 117 MiB, srt-proxy counts the decider as dead.